# Recipe: a traced trial of context editing with the Anthropic Python SDK

**Use this when** you want to try the context editing beta from a one-off Python job and have the request show up in a tracing tool that patches `httpx`, such as OpenTelemetry's `HTTPXClientInstrumentor` or Sentry's `httpx` integration.

```python
import httpx2

httpx2.alias_httpx()

# Import and start the tracing tool here, after the alias.

from anthropic import Anthropic

with Anthropic() as client:
    response = client.beta.messages.create(
        model="claude-opus-5-6",
        max_tokens=1024,
        messages=[{"role": "user", "content": "Hello, Claude"}],
        betas=["context-management-2025-06-27"],
    )
```

**Step 1: alias first.** The SDK makes its requests with `httpx2`, a fork of `httpx`, so those tracing tools miss them by default. Call `httpx2.alias_httpx()` once at startup, ahead of any import of `httpx`. The effect is process-wide: every later `import httpx` resolves to `httpx2`.

**Step 2: go through `client.beta`.** Most beta API features are reached through the client's `beta` property. Betas are there so that developers can test new functionality and give feedback early.

**Step 3: name the feature.** A beta feature is switched on by its beta header, listed in `betas` on the call that creates the message. The header for context editing is `context-management-2025-06-27`.

**Step 4: release the connections.** The `with Anthropic() as client:` form closes the client on leaving the block.

**Variations on cleanup.** If the client is created in one function and used in others, call `client.close()` when the work is finished. If you do neither, the SDK's default applies, and the underlying HTTP connections are closed when the client is garbage collected.